**Session Notes plugin for Claude Code: just a single hook, correct?**

Correct. Under "What's included", the Claude marketplace listing for Session Notes shows exactly one component, a file named `register.tsx`, and labels its type as Hook. No other components appear in that list. Session Notes is the plugin that adds a private notepad, reached with `/notes`, to each Claude Code session. Its listing describes the notes as stored in a plain file on the user's computer and never sent to Claude, and `register.tsx` is the only piece it names as part of the package.